Once the model ID reads `claude-fable-5-2`, a developer coming from Claude Fable 5.1 has five questions to answer. Does the code edit conversation history? Do conversations switch between models? Has computer use moved to the toolset, `computer_toolset_20260801` (required outside Amazon Bedrock)? Has the advisor tool's advisor been updated? Have the evals been run again? Taken in that order, these questions form the review list for migrating to Claude Fable 5.2.